The code challenge in Sign in with Claude (Claude Platform, beta) is the `S256` hash of a random secret called the code verifier. Both belong to Proof Key for Code Exchange (PKCE), which this flow requires with the `S256` method. The challenge goes into the authorization request in Step 1. The verifier is left out of that URL and is sent in Step 3, when the back end exchanges the code for an ID token.

```python
code_challenge = create_s256_code_challenge(code_verifier)
```

The Python function comes from `authlib.oauth2.rfc7636`.